Picture Claude 4 or a later model exploring a project through tools: it has several directories to list and 3 files to open. Multiple read-only commands like `ls` or `list_dir` should always run in parallel, and the reads should go out as 3 parallel tool calls so that all 3 files reach context at the same time. Those are the two examples written into the stronger parallel tool use system prompt, the one enclosed in `<use_parallel_tool_calls>` tags.